A home-renovation estimator builds its per-job agent settings from a dictionary and fills every unused key with `None`. Some runs lose their system prompt, and other requests fail outright.

The cause lies in how Claude Managed Agents (beta) reads an `agent_with_overrides` object, the form of `agent` that changes configuration for one session. Leaving a field out and sending it as `null` mean different things:

- An omitted field is inherited from the referenced agent version.
- A field with a value replaces the agent's value in full.
- A field set to `null`, or to an empty array for list fields, is cleared for the session.

Clearing always works for `system` and `skills`. A `null` `model` returns a 400 error. Clearing `tools` fails while the session still has skills, and clearing `mcp_servers` fails while `tools` holds an `mcp_toolset` referencing one of those servers. The estimator should drop unused keys.